JAKALA's hybrid agent model pairs production agents built on the Claude Agent SDK with a human pod that reviews, approves and executes the actions the agents propose. JAKALA is a data and AI company headquartered in Milan. According to Anthropic's case study of the company, client accounts running this model saw the campaign-optimization cycle compress from 5 to 7 working days to under 24 hours. The earlier cycle on a complex multi-channel account involved pulling data from 8 to 12 systems, consolidating it by hand, running scenarios, building a deck and presenting it to the client.